Suppose the transport protections of MCP Tunnels, the private-beta feature connecting Claude to private-network MCP servers, were breached at the tunnel or TLS level. What would still stop unauthorized tool calls is application-layer authentication on each server, which is why every MCP server should require OAuth per the MCP spec. A separate concern is admin sessions, since the claude.ai Console is where tunnel tokens are generated. To put those sessions under an identity provider's session controls, enable and enforce SSO for the claude.ai organization.